Whether a refusal in the middle of a tool call gets a second model depends on how the Claude API request was sent. Without streaming and without a schema, the request is retried. On a stream, the refusal comes back to the caller instead, possibly with incomplete input in the unfinished tool-use block, and possibly with a token that supports the caller's own retry. Client, server and MCP tools are all treated this way. The rule is part of server-side fallback (beta), whose fallback models are able to call tools as the requested model does.